**Which accounts do the dictation privacy terms cover?**

*Q: I have a personal Pro account that I also use with Claude Code, and my employer has Claude for Work. I read that dictated audio is deleted, chat text is kept, and voice isn't used for training. Does that apply to both?*

A: That description of dictation (speaking a prompt that the Claude mobile apps convert to text) is stated for consumer products such as Claude Free, Pro and Max, including when accounts on those plans use Claude Code. Your personal Pro account is therefore covered.

Claude for Work is a commercial product, as is the Anthropic API, and Anthropic documents commercial products separately. For your employer's account, consult the commercial documentation and don't assume the consumer statement carries over.